To learn whether a Claude API feature still in beta can handle protected health information under HIPAA readiness, look for an explicit listing in Anthropic's feature eligibility table for API data retention. Without that listing, the general rule applies and the Business Associate Agreement (BAA) does not cover the beta feature. Content that has been flagged, and data under a legal hold, appear on the same list of exclusions from HIPAA readiness.